A product manager for a hackathon judging platform asks for two small interface touches: a sidebar listing everyone who is presenting right now, and a highlight on the one active presenter. The developer wants to look both up on demand.

Two methods on the media stream of the Zoom Video SDK for Web, imported from `@zoom/videosdk`, supply the answers. `stream.getShareUserList()` returns who is currently sharing, which fills the sidebar. `stream.getActiveShareUserId()` returns the user ID of the active sharer, which drives the highlight. The `ScreenShareManager` example class in the partner-built Zoom plugin of Anthropic's knowledge-work-plugins repository wraps both, and neither call takes arguments or is awaited there.

```javascript
import ZoomVideo from '@zoom/videosdk';

const stream = client.getMediaStream();
const sharers = stream.getShareUserList();
const activeShareUserId = stream.getActiveShareUserId();
```